**Q: The Agent Skills spec is strict about `name`, so my loader refuses any skill whose name differs from its folder. That's the correct behavior for a client, isn't it?**

It's stricter than recommended. The specification does set strict constraints on `name`: matching the parent directory, a character set, and a maximum length. A client, though, is advised to validate leniently, warning about problems while still loading the skill where possible. Two cases call for a warning followed by a normal load:

- The name doesn't match the parent directory name.
- The name exceeds 64 characters.

Relaxing the rules here is deliberate, because it improves compatibility with skills authored for other clients. Leniency has limits: skip the skill and log an error if its description is missing or empty, or if its YAML is completely unparseable.